**Q: What's the `kv` table in the Claude apps gateway database? Do I need a cron job to clean it?**

No cron job is needed. The `kv` table in the Claude apps gateway's Postgres database holds two kinds of rows: device grants, which have a 10-minute time to live (TTL), and rate-limit counters. Retention is set per row, with each row carrying its own TTL.

The gateway does the cleanup itself. A loop that runs every 30 seconds expires the `kv` rows that are past their TTL. Separately, an hourly sweep enforces the retention windows on the spend tables, so those are trimmed on a slower schedule than `kv`.